"Building with Claude on Google Cloud" was a session at Code with Claude. It was billed as a live build that would go "from zero to deployed in thirty minutes." According to the session's description, the thing being built was a feedback app spanning five roles and the full software lifecycle. The description also told attendees that they could test the finished app at the end of the session.